**Format of a Wolfram Alpha LLM API tool result**

The Wolfram Alpha LLM API returns plain text divided into labeled parts, and the Claude Cookbook recipe of April 3, 2024 (Python `anthropic` SDK) hands that text to Claude as the tool result. Typical labels cover the query, the input or input interpretation, and the result. Extras also appear, such as unit conversions, image URLs, Wolfram Language code and a link to the Wolfram|Alpha website result. The square root result begins as follows:

```
Query:
"square root of 1764"

Input:
sqrt(1764)

Result:
42
```